The iOS lifecycle workflow guide for the Zoom Meeting SDK, part of the partner-built Zoom plugin in the anthropics/knowledge-work-plugins repository, describes a core sequence of six steps. An app begins with launch and permission strategy, then moves to SDK initialization and auth callbacks. Third comes the join/start decision branch, and fourth is in-meeting event wiring. The fifth step handles background/foreground transitions and interruption recovery, and the sixth is leave/end and cleanup.